**Our agents have months of memory files and notes. Should all of it carry over to Claude Fable 5.2?**

Clean it up before you migrate. Memory files, notes and instruction files gather cautions as time passes, and the model may have authored some of them itself. Claude Fable 5.2 can follow such instructions closely and ask for approvals it doesn't need.

Delete any caution whose reason no longer applies. Rewrite absolute rules so that they state their scope and their reason. Claude Fable 5.2 reads "never" as absolute, so "ask for approval before deleting files" suits better than "never delete files" when the model should remain responsible for that action. If your system is already stuck, consider a restart with trimmed memory and notes.